**Porting Bun from Zig to Rust sounds enormous. How did Jarred Sumner actually split it up across Claude Code workflows?**

By Anthropic's account, he ran a sequence of dynamic workflows, each orchestrating parallel subagents. One worked out the right Rust lifetime for every struct field in the Zig codebase. The next wrote each `.rs` file as a behavior-identical port of its `.zig` counterpart, with hundreds of agents working in parallel and two reviewers assigned to every file. A fix loop followed, driving the build and the test suite until both ran clean. Once the port had landed, an overnight workflow dealt with unnecessary data copies and opened a PR for each one for final review.